No recommendation to produce a document should come before the forum's waiver doctrine has been confirmed for every privilege claimed. Waiver calls also remain marked `[UNCERTAIN]`, and that marker is lifted only once counsel has confirmed the call. These two instructions to Claude appear in the privilege-log-review skill, a first-pass privilege log review tool in the litigation-legal plugin, which Anthropic publishes in its claude-for-legal repository on GitHub.